**The cheaper Claude config scored a little lower on my eval. Can I just look at the gap and judge whether it's close enough?**

Deciding after you see the result breaks the rule. The quality-band gate in a Claude cost-reduction search needs the band stated before running. You name how far the score may sit from the incumbent, the configuration you currently use, and then check whether the candidate falls inside that band. The score that counts is the held-out score. Passing this check settles only one of three adoption gates, and the candidate must also clear the cost margin and mechanism gates before you adopt it.